Moving the current database aside comes first, and giving its name to the restored copy comes second, when you restore self-hosted Claude Managed Agents. Docker Compose does both in one command that connects with `-d postgres`:

```bash
docker compose exec -T postgres sh -c 'psql -U "$POSTGRES_USER" -d postgres \
    -c "ALTER DATABASE $POSTGRES_DB RENAME TO ${POSTGRES_DB}_upgraded" \
    -c "ALTER DATABASE ${POSTGRES_DB}_restored RENAME TO $POSTGRES_DB"'
```

A Kubernetes deployment needs a database administrator login on the `postgres` database, with all components already stopped. There the work is `ALTER DATABASE <database> RENAME TO <database>_upgraded;` and then `ALTER DATABASE <database>_restored RENAME TO <database>;`.